**Is a planned key migration on GCS something we can do entirely ourselves?**

*Nothing is broken. We just want our Enterprise Frontier Safeguards customer-owned storage on Google Cloud Storage under another key. I have a new bucket name chosen and an empty folder ready for a fresh setup file.*

Hold off on both until you've contacted your Anthropic account team. Using another key starts with them, and that contact comes before you register a new bucket with a new name and apply a new setup file from a new empty folder. The same order holds when a default key was changed and can't be set back. Don't edit the current bucket's default key in the meantime, since every attach checks it against the key at activation. Enterprise Frontier Safeguards on Claude Platform is in beta.